A high school science teacher has made a short Claude Motion video to explain an experiment to her class. It is close to what she wants, but she would like to keep working on it, and she would rather do that editing in Mirage. Her question is how to get the video from one place to the other.

The Claude marketplace lists a plugin for exactly this step, called Claude Motion to Mirage. Its purpose is to import a Claude Motion video into Mirage so that the video can be edited further there. The teacher opens the plugin's listing, which carries an "Add to Claude" link that opens in a new tab. With the plugin, she brings her video into Mirage, and the remaining editing happens in Mirage.